An agent that calls a tool, waits for the result and then chooses its next step is making a chain of dependent requests. On the Claude API that chain cannot be sent to the asynchronous queue as it stands, since every queued request has to stand alone and complete in one shot. Deferring the work therefore means changing the task's shape, for example by gathering the needed records up front. This independence requirement belongs to the Batch API.